Programmatic tool calling has three feature incompatibilities on the Claude API. The feature lets Claude call your tools from code in the code execution container and requires `code_execution_20260120` or later.

* **Structured outputs:** a tool with `strict: true` is not supported with programmatic calling.
* **Parallel tool use:** the setting `disable_parallel_tool_use: true` is not supported with programmatic calling.
* **Tool choice:** `tool_choice` cannot force a specific tool to be called programmatically.